Resumable Messages, enabled on a Claude request by turning on `resumption`, does not combine with the token flow of fallback credit, the Messages API beta (`fallback-credit-2026-07-01`) that discounts retrying a refusal on another model. Such a request can't send `fallback_credit_token`. When it is refused, both `fallback_credit_token` and `fallback_has_prefill_claim` come back as `null`. For these requests the resumption token gives the same credit on a retry to another model.